A person who asks Claude to blend their own recorded voice with accompaniment audio and adjust the levels is making the request that one skill in MegaScenes' Song Generator plugin is written for. Claude's instructions in that case have two steps: have the finished file created with MegaScenes, then hand the person that file's link. The skill carrying these instructions, included with the plugin in the Claude marketplace, is named vocal-accompaniment-megascenes.